# Porting notes: bringing `httpx` habits to the Anthropic Python SDK

Teams that already use `httpx` often try to reuse their client objects and tooling with the Anthropic Python SDK. The SDK sends Claude API requests through `httpx2`, an API-compatible fork of `httpx` that is installed as a separate package. Each habit below needs a small change for that reason.

**Old habit: hand the SDK an existing `httpx` client.** The `http_client` argument accepts only `httpx2` clients, and a client from the `httpx` package raises a `TypeError`. A raw `httpx2.Client` or `httpx2.AsyncClient` has the right type, but `DefaultHttpxClient` and `DefaultAsyncHttpxClient` are the classes that keep the SDK's default configuration, such as timeouts and connection limits. Use them to set proxies or transports.

```python
from anthropic import Anthropic, DefaultHttpxClient

client = Anthropic(
    http_client=DefaultHttpxClient(proxy="http://my.test.proxy.example.com"),
)
```

The per-request form is `client.with_options(http_client=DefaultHttpxClient(...))`.

**Old habit: trace outbound calls by patching `httpx`.** OpenTelemetry's `HTTPXClientInstrumentor` and Sentry's `httpx` integration patch `httpx` itself, so by default the SDK's traffic passes them unseen. One call at startup fixes this, provided that nothing has imported `httpx` yet:

```python
import httpx2

httpx2.alias_httpx()
```

Afterward, `import httpx` resolves to `httpx2` everywhere in the process, not only in the file that made the call.

**Old habit: put test setup in `conftest.py`.** The mocking tools `respx` and `pytest-httpx` also need the alias, but their `pytest` plugins import `httpx` before a call in `conftest.py` runs. Save the two lines above in a module of your own, for example `early_alias.py`, and have `pytest` load it first:

```bash
python -m pytest -p early_alias
```